**Questions and answers about /build-zoom-phone-integration**

*What is it?* It is a reference skill for Zoom Phone, found in the partner-built Zoom plugin for Claude in Anthropic's knowledge-work-plugins GitHub repository.

*When is it meant to be used?* Its description says to use it after routing to a phone workflow. The work it supports is implementing OAuth, Phone APIs, webhooks, Smart Embed events, URI schemes, CRM or CTI dialers, or call handling automation.

*Which phrases does it list as triggers?* Product terms include "zoom phone", "zoom phone api", "zoom phone webhook" and "phone smart embed". Call-related terms include "call history", "call handling" and "call element". The list also has "zoomphonecall", "zoomphonesms" and "phone crm integration".

*What CRM scenarios does it describe?* One is a softphone pane in the CRM, built on Smart Embed (Zoom Phone's iframe and postMessage surface) with contact search/match callbacks. Another is click-to-call from an account or contact table via `zp-make-call`. A third is call disposition, which uses `zp-save-log-event` and a custom notes page.

*What sequence does it suggest for a build?* Its common lifecycle pattern runs through seven steps. It starts with account prerequisites (Zoom Phone license, admin setup, SMS readiness) and an OAuth app with scopes created in Marketplace. The builder then chooses an integration surface and captures real-time events through Smart Embed events and/or webhooks. The last three steps are persisting call identifiers to correlate records, applying migration-safe data mapping, and hardening security.